**Q: I assumed the CorralData connector could create boards but had nothing for filters. Is that right?**

No, it covers both. For boards, the CorralData connector for Claude lists five tools: `list_boards`, `get_board`, `create_board`, `update_board` and `duplicate_board`. For board filters it lists three more: `list_board_filters`, `get_board_filter` and `create_board_filter`. The two groups differ slightly in shape. The board group includes update and duplicate tools, while the board filter group on the Claude marketplace listing consists of list, get and create. Together they back the listing's claim that Claude can manage boards and filters in CorralData, the AI analytics platform, from inside a conversation.